**Required scopes for Zoom Apps**

"Required Scopes" is a table in the Zoom plugin's Zoom Apps SDK OAuth reference that lists four OAuth scopes for Zoom Apps. `zoomapp:inmeeting` covers in-meeting functionality and is marked as the most common. `user:read` lets the app read a user profile. `meeting:read` allows reading meeting details, while `meeting:write` allows creating or modifying meetings. The Zoom plugin is partner-built and lives in Anthropic's knowledge-work-plugins repository on GitHub.